**Why a failed Plugins API upload must be checked, and how to recognize your own**

The Plugins API on Claude Platform has two upload requests: Create a plugin and Create a version. Neither accepts an `Idempotency-Key`, so a repeated upload can store the same files twice. Three situations leave you unsure what happened: the upload failed with a `5xx`, the response was lost, or you received an error that might follow your own retry. In each of them, find out what the first attempt stored before going on. The method depends on the endpoint. A create is checked by sending it again, and a version upload is checked by listing the plugin's versions.

Both methods depend on deciding whether an object came from you. The main evidence is `created_by`. A plugin or a version is yours when `created_by` is an `api_actor` carrying your key's `api_key_id`. An earlier upload made with the same key shows that ID.

The ID is not always enough. You might not know it, or several runs might share one key. In those cases, also compare the version's `release_notes` with the value you uploaded, which works only if every build has its own value. When the object in question is a plugin, follow its `latest_version_id` and read the `release_notes` of that version.

Doubt resolves in one direction. A `release_notes` value of `null`, or any other reason that you cannot tell, means you treat the plugin or version as not yours.